Priya runs a research agent that reads legal filings for hours. Her own script counts the input tokens and, when the conversation grows too long, asks Claude for a summary and splices it back in by hand.

The beta Claude Messages API (`POST /v1/messages`) can take over this job. Its `context_management` parameter holds a list of `edits`, and an edit of type `compact_20260112` automatically compacts older context once a configured threshold is reached. The threshold is the optional `trigger`, measured in input tokens. If Priya leaves `trigger` out, it defaults to 150000 input tokens. To compact earlier, she sets her own value:

```json
{
  "context_management": {
    "edits": [
      {
        "type": "compact_20260112",
        "trigger": {"type": "input_tokens", "value": 100000}
      }
    ]
  }
}
```

A request that uses `context_management` cannot also set the separate top-level `compaction` parameter.